**The SDK thread helper handled a refusal without any code from me. I take it schema failures get the same treatment?**

Not necessarily. For message threads (beta on the Claude API), the SDK thread helper does recover from `stop_reason: "refusal"` alone: it doesn't keep the refused turn, and its next turn opens a new thread. A response that doesn't match your schema is different, because the helper can keep it. On models later than Claude 5.5, such a response can stop with `schema_enforcement_failed`. Look at the helper's params, and if they end with that `assistant` message, take it out of `messages` before creating the new thread, so the create request ends with your last message.